`claude-fable-5-1` selects Claude Fable 5.1, which succeeded Claude Fable 5 at the same $10 / $50 price per million tokens. Its new features are per-message `effort`, turn-scoped `clear_at` system messages, progress updates via `thinking.display: "updates"`, and content provenance. It also outperforms Claude Fable 5 in computer use, vision, long-context retrieval, multistep research, long-running agentic coding, and knowledge work with documents, spreadsheets and slides. For new work, `claude-fable-5-2` is preferred.